Four kinds of teaching work are covered by seven components in one Claude plugin. Checking a curriculum sequence is handled by `audit-sequence` and `sequencing-auditor`. Surfacing pupil misconceptions falls to `find-misconceptions` and `misconception-miner`. Applying Oak's six curriculum principles is the job of `oak-curriculum-principles` and `oak-curriculum-principles-mcp-enabled`, while `oak-accessibility` deals with accessibility. All seven come with the Oak National Academy plugin in the Claude marketplace.